**Q: I've deployed other Claude models in Microsoft Foundry without much prep. Is adding Claude Opus 5.6 the same routine?**

Two things deserve a look first. Claude Opus 5.6 (model ID `claude-opus-5-6`) has a data retention requirement, and you should check it before you deploy the model.

The second point is hosting. Microsoft Foundry has two hosting options for Claude, Hosted on Azure and Hosted on Anthropic, and Claude Opus 5.6 is available only as Hosted on Anthropic, where inference runs on Anthropic infrastructure. If you need Azure hosting or a US Data Zone deployment, select a different model, one that is hosted on Azure.